**Looking up a project document's details without its text (Claude Compliance API)**

When only descriptive data about a project document is wanted and its text is not, the Claude Compliance API offers a request that omits the content body. Adding `/metadata` to the document path yields metadata only, and dropping that suffix yields the text content.

```
GET /v1/compliance/apps/projects/documents/{document_id}/metadata   (metadata only)
GET /v1/compliance/apps/projects/documents/{document_id}            (includes text content)
```

The first of these two sibling endpoints is called "Get project document metadata".